A product designer with an idea for a web app and no coding background asks a colleague what she would have to do to see it built by the agent in anthropics/riv2025-long-horizon-coding-agent-demo, the archived repository from the AWS re:Invent 2025 demo.

The trigger is a GitHub issue. Creating it is not enough, because a team admin has to approve it by adding a rocket (🚀) reaction. After that approval the agent, which runs in an AWS container, takes over: it clones the repo, writes all the code, commits it and deploys a live preview. The repository's ONBOARDING.md is explicit about how much of the result comes from people: "No human writes a single line of the generated app." The human steps in this flow are writing the issue and approving it.